**The `ad-manager` skill**

`ad-manager` is a skill in the Claude for Small Business plugin, described in its marketplace listing as "The ads consultant that becomes an ads agent." It reads paid-ad performance natively through the TikTok Ads connector. For other ad platforms, it reads performance via a Zapier connection made with `build-connector`, the plugin's skill for linking tools that have no official connector.